The `-remaining` and `-reset` fast mode headers on a Claude API response describe current capacity under the fast mode rate limit, the allowance for `speed: "fast"` requests. `anthropic-fast-input-tokens-remaining` and `anthropic-fast-output-tokens-remaining` count the input and output tokens still available. `anthropic-fast-input-tokens-reset` and `anthropic-fast-output-tokens-reset` give the time at which the input token limit and the output token limit each reset.